"How Cursor is pioneering new coding frontiers with Claude Opus 4" is a webinar offered on demand in the resources section of claude.com. It is billed as a technical deep dive, and its speakers come from two companies. Anthropic is represented by Dianne Penn, Head of Product Management (Research), and David Hershey, Member of Technical Staff. Cursor, which makes an AI code editor, is represented by Aman Sanger, its Co-Founder and CTO.